A polished summary and a confidently invented citation can come from the same mechanism. Large language models in general assemble each answer token by token, predicting what should follow. Well-worn tasks such as summarizing and reformatting suit that process very well, yet the process can also yield text that sounds true and isn't. The Claude Academy course "AI capabilities and limitations" calls this property Next Token Prediction and teaches learners to identify where fabrication concentrates.